Polling of a CMA environment's work queue pauses whenever the dispatcher is already provisioning as many sessions as it is allowed to. The ceiling counts handoffs in flight, meaning sessions being given a Kubernetes sandbox pod. Operators of `cma-dispatcher`, from anthropics/anthropic-cli, can set it through the `CMA_DISPATCHER_MAX_CONCURRENT_HANDOFFS` variable or the matching flag, `-max-concurrent-handoffs`.